Every time a drafting assistant for an architecture studio starts a job, the developer pastes in the same long notes on drawing conventions, layer naming and review steps. He would like that know-how packaged once and reused.

Claude Managed Agents, which is in beta and needs the `managed-agents-2026-04-01` beta header, has Skills for this purpose. Skills attach reusable, filesystem-based expertise to an agent for domain-specific workflows. The studio's conventions are domain knowledge that repeats from job to job, so they fit as a skill attached to the agent.

Skills answer a different question from permission policies. A skill gives the agent expertise for a workflow. A permission policy (`auto`, `always_ask` or `always_allow`) controls which tool calls can run across the agent toolset, MCP toolsets and custom tools.